The initiating-coverage skill, Anthropic's five-task equity research report workflow in the financial-services GitHub repository, tells Claude to load only the reference file tied to the specific task being performed. That file holds detailed step-by-step instructions and is read at the start of the task. The skill warns against loading multiple reference files at once, giving the reason that the files are very large.